# Roll-Forward Schedules in the month-end-closer Plugin

A roll-forward explains how a balance-sheet account moved from its opening figure to its closing figure over one period. Anthropic's GitHub repository anthropics/financial-services includes a skill named roll-forward for this job, inside the month-end-closer agent plugin. The skill rests on one relationship: beginning balance plus activity less reversals equals ending balance. Every component of that relationship is tied to the general ledger (GL).

The skill is intended for month-end close packages and for audit support. It takes three inputs: an account (or a group of accounts), an entity and a period. From those, Claude is to produce a schedule that connects the beginning balance to the ending balance.

The schedule follows a fixed layout, with a letter standing for the amount on each line:

```
Beginning balance (per prior-period close)      X
  + Additions / new activity                    A
  + Accruals booked this period                 B
  − Reversals of prior accruals                (C)
  − Payments / settlements                     (D)
  ± Reclasses / adjustments                     E
  ± FX translation                              F
Ending balance (per GL at period end)           Y
```

The first and last lines are the two endpoints. X comes from the prior-period close, and Y comes from the GL at period end. The six lines between them fall into three pairs. Additions or new activity (A) and accruals booked in the period (B) are added. Reversals of prior accruals (C) and payments or settlements (D) are subtracted, and they appear in parentheses. Reclasses or adjustments (E) and foreign exchange (FX) translation (F) can move the balance in either direction, which the ± sign marks.